**How do I tell whether Claude's entity extraction is any good?**

Score it with precision and recall against a gold set, which is a hand-labeled list of correct answers. Precision is the share of extracted items that match gold, and recall is the share of gold items that were found. The Claude Cookbook knowledge graph guide ships two files for this. `data/sample_triples.json` is a small hand-labeled set that covers two of the articles in its Apollo corpus. `data/alias_map.json` normalizes surface-form variants, meaning different spellings of one name, to the gold names. With that map, "the Moon" and "Moon" count as the same hit rather than as a miss.